**One shared header list breaks a research agent's long sessions**

A market research agent sends the same list of beta headers on every Claude API call, including `task-budgets-2026-03-13` for task budgets. Its conversations live on message threads, which the API stores, and use threshold compaction (beta), which summarizes older context once input tokens reach a trigger. After some summaries, the replacement thread answers once but was never stored.

The task budgets header should not be sent on a thread that uses the `compact_20260112` edit. With that header, the `compaction` block might carry a value in `encrypted_content`. The API serves a create request containing such a block, but it doesn't store it.

The developer has two choices. If the thread matters more, drop `task-budgets-2026-03-13` and keep sending `message-threads-2026-08-12` and `compact-2026-01-12`. If the agent needs task budgets, send the conversation without the `thread` field.